**`SCRIPT gate DIR` in the math-proof siege skill**

The gate command of the ledger script (written SCRIPT) sets the shape of the proof tail, the steps that follow the rounds in `/math-proof:siege`. DIR is the run directory.

```
SCRIPT gate DIR
```

Output beginning `CONCLUDE` means the claims ledger holds the headline goal settled and certified by two separate verify queries, so the tail is SHORT. Anything else, normally `REJECT: …`, makes it FULL. The exception is a line beginning `ERROR:`, which signals a malformed command (DIR comes first, as an absolute path); it is corrected and rerun before deciding. state.md records "tail: short" or "tail: full" and the gate's line.